**Q: Our Claude API app feels slow and I have a dozen ideas for fixing it. Should I run one big experiment comparing all of them?**

Only if three conditions hold. A measured latency search, meaning a structured comparison of many latency changes to a Claude API workload, needs an eval that covers that workload, a real wish to weigh many changes against each other, and a budget for measuring that is approved or about to be approved.

Your dozen ideas cover the second condition. Check the other two: does your eval exercise this particular workload, and has someone agreed, or nearly agreed, to pay for the measurement runs? If any of the three is missing, skip the search and try one change at a time.